`ZoomMtg.init()` in Zoom Meeting SDK Web Client View accepts boolean options, each false by default, that hide or skip parts of the full-page interface. `disableInvite` hides the invite button, `disableCallOut` the call out option, `disableRecord` the record button and `disableJoinAudio` the join audio option. `disablePreview` skips the audio/video preview, `hideShareAudioOption` hides the "Share tab audio" checkbox, and `disablePictureInPicture` disables picture-in-picture (PiP) mode. `disableZoomLogo` removes the Zoom logo and is deprecated.

```javascript
ZoomMtg.init({
  leaveUrl: '/meeting-ended',
  disableInvite: true,
  disablePreview: true
});
```